Every afternoon, a freight dispatcher sends paperwork to a warehouse by fax, confirms that it arrived, and looks for a reply. He is tired of jumping between his conversation with Claude and a separate program for each of those steps.

The Fax.Plus plugin for Claude handles all three jobs. According to its Claude marketplace listing, a user can send faxes with attachments, check delivery status and view received faxes, "all through natural conversation". Fax communications are managed directly from Claude, without switching apps.

In practice, the dispatcher adds Fax.Plus with the "Add to Claude" button on the listing and then makes his requests in ordinary language. He can ask to fax the attached paperwork to the warehouse, later ask about that fax's delivery status, and then ask to view the faxes he has received.